Context "overhead," in Anthropic's guide "Building always-on agents," is what the agent loads before doing any work: the system prompt, tool definitions, and memory files. It is included in every run, so Anthropic recommends keeping it lean and using prompt caching to lower costs. What comes after it depends on the session, the transcript of messages and tool calls that a run works inside. A new session holds only the overhead and the events that triggered the run. An existing session also brings back the messages and tool calls from its earlier runs.